**Service Specific Terms and signing in with Claude**

The Service Specific Terms, together with the developer's agreement with Anthropic (the Commercial Terms of Service are one example), govern signing in with Claude, including the flow where new users sign up while adding a connector. The feature is a Beta Service, which means prerelease software. During the beta its endpoints, its parameters and its behavior are all subject to change, and it might not be suitable for production use.